**I've run plenty of admin automations where scripted edits leave no trace. When my job updates Claude's settings for a Slack channel, is that recorded anywhere?**

It is. A change made to Claude Tag through the Claude Tag API records events in the Activity Feed. Claude Tag is Claude working as a teammate in Slack, and its API is a beta available only to Claude Enterprise organizations.

The Claude Tag Activity Feed events reference is where you look up which events a change records. For a different question, namely which settings apply in a channel or workspace and where each one comes from, use the API's audit capability.